Anthropic's guide "Using LLMs to secure source code", published May 27, 2026 and focused on working with Claude Opus, reports a pattern that one team noticed across its findings. The model performed best on systems that had well-documented threat models, system design docs, requirements and constraints. That team said that when the threat model was well-defined, the model's findings "were exploitable 90 percent of the time."